Java keeps its ordinary `AnthropicClient` type when the target is Amazon Bedrock's `bedrock-mantle` endpoint; what changes is the backend plugged into the builder. After `client.messages().create(...)` returns, a stream over `message.content()` picks out the first text block. The backend is `BedrockMantleBackend`, and its `fromEnv()` method finds the region through the default AWS Region provider chain.

```java
import com.anthropic.bedrock.backends.BedrockMantleBackend;

AnthropicClient client = AnthropicOkHttpClient.builder()
    .backend(BedrockMantleBackend.fromEnv())
    .build();

Message message = client.messages().create(
    MessageCreateParams.builder()
        .model("anthropic.claude-haiku-4-5")
        .maxTokens(1024)
        .addUserMessage("Write a short greeting.")
        .build()
);

message.content().stream()
    .filter(ContentBlock::isText)
    .findFirst()
    .ifPresent(block -> IO.println(block.asText().text()));
```